**Q: I figured official documents always beat chat messages in the enterprise-search `search` skill's ranking. True?**

Only for factual questions. The `search` skill in Anthropic's enterprise-search plugin lists authority as one of four ranking factors, and it makes authority depend on what is being asked. The rule reads: "Official docs > wiki > chat messages for factual questions; conversations > docs for "what did we discuss" queries". For a factual question, then, Claude is told to rank an official doc above a wiki page and a wiki page above a chat message. For a question about what was discussed, the order flips and conversations outrank docs. Authority is weighed alongside relevance, freshness and completeness.